`netsuite-suiteskills-operations` is the skill for Inventory and Operations work in NetSuite SuiteSkills, a Claude marketplace plugin that includes five skills. The plugin's listing names several items under it, including Fulfillment performance insights, Inventory Exceptions Review, Transaction Inventory Impact, Inventory movement insights and NetSuite Inventory Availability Lookup. Finance, sales, workforce and onboarding each have a separate skill in the plugin.